After a rebrand, the internal wiki at Jonas's company has a new title, and its connector in Claude Desktop still shows the old one. Jonas's first idea is to edit `name` in the connector's entry under `managedMcpServers`, the setting that lists the organization's MCP servers.

That is the wrong field for a rename. Claude Desktop v20.24353.0 (2027-01-05) added `displayName` to `managedMcpServers` entries for third-party (3P) deployments. An administrator who wants to rename a connector changes `displayName` instead of `name`.

The reason is what users have already set up around the connector. When Jonas leaves `name` as it is and puts the new title in `displayName`, his colleagues keep their choices, their sign-ins, and their scheduled tasks.